An analyst at a travel booking site designs a report of Anthropic staff views of the site's Claude content. His draft has a column for the reviewer's email address, and it comes out empty on every row. He suspects a parsing bug.

The parser is working. Access Transparency records each human view as an `anthropic_access` activity on the Compliance API Activity Feed, and it doesn't disclose the individual employee. The `actor` field always has the value shown in this excerpt:

```json
{
  "actor": { "type": "anthropic_actor", "email_address": null },
  "accessor_department": "Safeguards",
  "reason_code": "safety_review"
}
```

Two other fields give the report useful columns. `accessor_department` is a string naming the Anthropic team that performed the access, for example `Safeguards`. `reason_code` is an enum giving the reason, for example `safety_review`. He can drop the email column and show team and reason instead.